**README and onboarding guide compared in the Engineering plugin's `documentation` skill**

The `documentation` skill in Anthropic's Engineering plugin (repository anthropics/knowledge-work-plugins) gives separate content lists for a README and for an onboarding guide. Each list has four items.

| README | Onboarding guide |
|---|---|
| What this is and why it exists | Environment setup |
| Quick start (< 5 minutes to first success) | Key systems and how they connect |
| Configuration and usage | Common tasks with walkthroughs |
| Contributing guide | Who to ask for what |

The README list opens with the project's identity and reason for existing, and it carries a time target: the quick start should bring a reader to a first success in under 5 minutes. The onboarding list has no time target. It begins with setting up the environment and ends by pointing to people, namely who to ask for what.

Four of the skill's writing principles bear on both documents. "Write for the reader" asks who is reading and what that person needs. "Start with the most useful information" is explained as "Don't bury the lede", the lede being the main point that a reader should meet first. "Show, don't tell" calls for code examples, commands and screenshots, which suit a README quick start as well as an onboarding walkthrough. "Link, don't duplicate" means referencing other docs rather than copying them, so an onboarding guide that needs configuration details already in the README would link to that README.